**Q: Getting a 400 from the Claude API after adding `defer_loading` to the wait tool. I thought every tool took that property?**

The wait tool (`wait_20261101`), a client tool that's part of async tools, is an exception to the usual property rules. Among the six optional tool definition properties, it accepts only `cache_control`, which sets a prompt-cache breakpoint at the tool definition.

The API returns a 400 error when the wait tool carries any of the other five:

- `strict`
- `defer_loading`
- `allowed_callers`
- `input_examples`
- `eager_input_streaming`

Remove `defer_loading` from the wait tool's entry to clear that error. If your code adds shared properties to every entry in the `tools` array, make it skip these five for the wait tool.